**What agent view leaves out**

Agent view, the research-preview screen that `claude agents` opens in Claude Code, lists background sessions, meaning conversations that keep running with no terminal attached. An interactive session open in another terminal is absent until you background it, for example by running `/bg` inside it. Subagents and teammates that a session spawns never get rows of their own in the list.